**How to show Claude's thinking summary while a response streams**

A chat interface on the Claude API can display a summary of Claude's thinking as it arrives and then display the answer. Thinking is the reasoning that Claude performs before replying. These steps cover the decisions involved.

1. **Set the `thinking` field for your model.** This field configures thinking, and each model has its own behavior for each value. Confirm what your chosen value does on the specific model that you call.

2. **Check the display default.** Thinking comes with display defaults, so find out which one applies to your request before building a panel that depends on visible text. Review the limits that apply with thinking as well, and leave enough room in `max_tokens`. It caps thinking and text together, and too low a value cuts off the answer.

3. **Handle both kinds of block.** Thinking blocks and redacted thinking blocks can each appear in a response. Summaries and signatures belong to these blocks, which can stream to your application and later be returned to the API.

4. **Render in order.** Show the summary as it streams in, then show the answer.

5. **Read usage at the end.** In a stream, `output_tokens_details` arrives only in the final `message_delta` event. A response's usage has this shape:

```json
{
  "usage": {
    "input_tokens": 64,
    "output_tokens": 505,
    "output_tokens_details": {
      "thinking_tokens": 163
    }
  }
}
```

Here 163 of the 505 billed output tokens went to thinking. Showing the summary adds nothing to the bill, since writing it is free and every `display` value costs the same.